Developers used to session budgets in Claude Managed Agents (beta) may expect a spending cap to be create-only, or its removal to be permanent. Scheduled deployments, which start sessions on a cron schedule, have neither restriction. A cap can be supplied when the deployment is created or introduced afterward through an update. It can be removed and later restored, with each change applying from the next fired session. Removal is done by setting the deployment's `budget` field to null on update, written `budget: null`.